The Eulerian Marketing Platform MCP, which connects Claude directly to a Eulerian Technologies account, covers Consent & Cookie Management, abbreviated CMP in its Claude marketplace listing. In this area Claude can configure three things: cookie consent rules, TCF v2 vendors and consent categories. It can also query the Cookiepedia database to retrieve information about vendors and tools.